Claude Mythos 5.2 and Claude Fable 5.2 are billed at identical per-token rates: $8 per million tokens (MTok) of input and $40 per MTok of output. That is below the $10 input and $50 output charged for the four older models in the tier, which are Claude Fable 5.1, Claude Mythos 5.1, Claude Fable 5 and Claude Mythos 5. For batch processing, Claude Fable 5.2 costs $4 / $20 per MTok, against $5 / $25 on Claude Fable 5.1.